**SVG diagrams, FLAC audio, an Excel workbook: which of these carry Content Credentials when Claude's code execution tool makes them?**

The SVG and the FLAC do; the workbook doesn't. On the Claude API, C2PA Content Credentials (a signed manifest in the file's metadata) are added to supported media that Claude produces in the sandbox, when you download it through the Files API. Supported formats include PNG, JPEG, GIF, WebP, TIFF, HEIC, AVIF, SVG, MP4, MOV, MP3, WAV, FLAC, and M4A.

Office documents, PDFs, and text files come back unsigned because they aren't supported formats for signing. Files that you upload are a separate case: they're stored as-is, and any Content Credentials they already carry remain in place.